Cowork has its telemetry configured separately from Claude Code cloud sessions. Cowork sessions don't receive an organization's server-managed settings, so OpenTelemetry variables placed in the server-managed `env` block, such as `CLAUDE_CODE_ENABLE_TELEMETRY` and the `OTEL_*` keys, don't configure what Cowork exports. An administrator who relies on that block for Claude Code cloud sessions shouldn't count Cowork as covered by it.